**When a Claude Code plugin sets the session's agent**

If Claude Code tells you `Plugin "<name>" set this session's agent`, the setting involved is the named plugin's `agent` setting. Plugin authors should know that this setting has been deprecated. Claude Code states the deprecation directly in a second message, ``A plugin's `agent` setting is deprecated``, which is the text to look for when checking whether a plugin relies on it.